**Hand-listing generated fields in the Anthropic TypeScript SDK**

Writing out generated fields by hand needs a guard wherever leaving one member out would cause a bug. The CLAUDE.md of the Anthropic SDK for TypeScript warns contributors against making such a list without a test to catch the omission, which it calls a tripwire. Three test files hold the tripwires that already exist. `tests/lib/TracksToolInput.test.ts` is one. The other two, `tests/api-resources/MessageStream.test.ts` and `tests/api-resources/BetaMessageStream.test.ts`, contain `Record<keyof …, true>` constants.